Since one differing byte in the prefix of a Claude API request invalidates all that comes after it, an application that wants cache hits has to keep its opening content stable. In practice that means not editing the system prompt between calls, emitting tool definitions in a fixed order, and deciding on purpose where changing content goes. These habits make up cache-friendly design for prompt caching: frozen system prompt, deterministic tool order, and deliberate placement of volatile content.